# Code review: a search-and-fetch request with no content limit

**Submitted code** (Python SDK, Claude Messages API):

```python
client = anthropic.Anthropic()

response = client.messages.create(
    model="claude-opus-5-6",
    max_tokens=4096,
    messages=[{"role": "user", "content": "Find recent papers on battery chemistry and analyze the best one"}],
    tools=[
        {"type": "web_search_20250305", "name": "web_search", "max_uses": 3},
        {
            "type": "web_fetch_20250910",
            "name": "web_fetch",
            "max_uses": 5,
            "citations": {"enabled": True},
        },
    ],
)
```

**Approved: tool wiring.** Listing `web_search` and `web_fetch` together in `tools` is the right way to combine finding pages with reading their full content in a single request.

**Change requested: bound the fetched content.** The prompt asks for papers, which are expensive to read. A 500 kB research PDF takes about 125,000 tokens. By comparison, a 100 kB documentation page takes about 25,000, and an average 10 kB webpage about 2,500. Five paper-sized fetches would come to about 625,000 tokens by that estimate. `max_uses` counts calls and says nothing about size. The parameter that guards against unintentionally large content is `max_content_tokens`, and it goes on the fetch tool:

```python
{
    "type": "web_fetch_20250910",
    "name": "web_fetch",
    "max_uses": 5,
    "citations": {"enabled": True},
    "max_content_tokens": 30000,
}
```

The value 30000 is only an illustration. Pick a number from the feature's needs and budget.

**Suggestion: log usage.** The response's `usage` object includes `server_tool_use.web_fetch_requests`, the count of fetch calls that the request made. Record it with `input_tokens` and `output_tokens`, so that the team can compare fetch counts with token consumption and tune both limits.